"Building AI-fluent organizations" is a Claude Academy tutorial for leaders who are building a culture of AI fluency. It offers a framework of three levers that drive organizational transformation with AI. The first is the mindsets people hold, the second is the AI-related skills they can use on complex tasks, and the third is the access they have. The tutorial treats these levers as interconnected parts that work as one system.